Asked to switch the team's workspace to US-only model runs, a junior developer on a comic trivia newsletter opens the Claude Console and finds the relevant dropdowns grayed out.

The setting is the workspace's inference geo, meaning where model inference runs. The normal steps in the Console are:

1. Open the Data residency page at `platform.claude.com/data-controls/residency`. Should the **Data controls** page load instead, look for its **Data residency** section.
2. Pick the workspace in the dropdown beside the **Data residency** heading.
3. Under **Inference geo**, choose the permitted geos in **Allowed** and the fallback in **Default**.
4. Click **Save**, followed by **Confirm**.

Missing or disabled menus can mean that the user's role doesn't allow the change, in which case an organization admin has to make it. On Claude Models on Google Cloud (Anthropic managed), both settings are always shown as read-only.